**Sonnet 5.5 and Haiku 5.5 against an Opus 5.5 baseline**

Sonnet 5.5 and Haiku 5.5 both beat Opus 5.5 on median task time (p50) at medium effort in the Claude Cookbook's latency eval from November 2, 2026. The Opus 5.5 baseline scored 98.4% correct with a 6.2s p50. Sonnet 5.5 cut 2.7 seconds and Haiku 5.5 cut 2.2, while accuracy fell by 3.9 points and 2.4 points respectively. Sonnet 5.5 came out ahead of Haiku 5.5 on time because it wrote far fewer output tokens.